**Q: Only some of my cells have a cell type annotation. I gather that's still fine for scANVI, correct?**

Correct. The scvi-tools data preparation reference in Anthropic's Bio-Research plugin says scANVI takes its cell type annotations from `adata.obs["labels"]`, and that this column can include "Unknown" for unlabeled cells. So cells you haven't annotated can stay in the AnnData object with that value. The column of labels is named through the `labels_key` argument when you register the data. The reference's own setup example uses a column called `cell_type`:

```python
scvi.model.SCANVI.setup_anndata(
    adata,
    layer="counts",
    batch_key="batch",
    labels_key="cell_type"  # Column with cell type labels
)
```

If your annotations are stored in `adata.obs["labels"]`, give that column's name to `labels_key`.